**Q: To hide latency I build the conversation summary in a background job and swap it in a few turns later. Any problem with Claude's thinking blocks?**

Yes, on Claude API models with preserved thinking, such as Claude Mythos 5.2 and Sonnet 5.5+. Those models tie each `thinking` block to the conversation that produced it, and the API checks that the history you send back matches. With background compaction, the conversation keeps going while the summary is prepared, so new turns are generated against the full history. When you swap the summary in, every turn produced above the swap point fails the check. Depending on the setting, that reasoning is dropped (`drop_block`) or the request fails (`error`). Unless you use the `compact-2026-09-04` beta, background compaction has no append-only client-side version.